**Q: Plenty of my customers have only bought once or twice. My understanding is that the review-reputation skill can't work out a personal pattern for them and falls back on a business-wide number. Right?**

Yes. The review-reputation skill in Anthropic's Small Business plugin normally judges whether a customer has gone quiet against that customer's own median gap between orders, and it applies that method to customers with three or more orders or jobs. With fewer than three there is no rhythm to measure. For those customers the skill tells Claude to compare the current gap with the business's median interval instead. It also requires Claude to label those results as an estimate in the report, which sets them apart from readings based on a customer's own history.